An agent that sizes rooftop solar systems reasons about a house, calls a sunlight-data tool and waits for the numbers. Its developer wants the reasoning stored for reuse and goes looking for a way to put the reuse marker on the reasoning itself.

That marker is `cache_control`, which sets a breakpoint for prompt caching on the Claude API, and a thinking block (the block that holds Claude's reasoning) can't carry one. The breakpoint belongs on later content, and the thinking block is cached as part of everything that precedes it:

```text
User:      Size a system for this roof.
Assistant: [thinking 1] [tool_use]
User:      [tool_result, cache breakpoint]
```

In a tool loop, the history gets cached at the moment the request containing the tool results is sent, and its thinking blocks are included.